Removing a project, folder, canvas, page, component, snippet, theme or design document is covered by a separate tool for each kind of object. The tools are `delete_project`, `delete_folder`, `delete_canvas`, `delete_page`, `delete_component`, `delete_snippet`, `delete_theme` and `delete_design_document`, and they appear in the tool list of Subframe, a design plugin listed in the Claude marketplace.